For months, a property-management firm's maintenance-ticket triage service has called Claude with a credential that acts as the engineer who first built it. The team now wants the service to have an identity that isn't one of its people.

Claude Platform offers a service account key for this. It is a Developer API key, the secret that lets code call the Claude API, whose **Linked account** is a service account. **Linked account** is the setting in the Claude Console's **Create key** dialog that decides who a key acts as.

Only organization admins can pick a service account there. The engineer isn't an admin, so she asks one to open `platform.claude.com/keys/api-keys`, click **Create key**, name the key and select the service account under **Linked account**. The admin copies the key immediately, because the Console displays the full value only once.